**How much output room should I give Claude Opus 4.8 when I run an agent at `xhigh` or `max` effort?**

Start with a max output token budget of 64k tokens, then tune from there. `xhigh` and `max` are the top two levels of the effort parameter, the setting that trades Claude's intelligence against token spend. At either level, Claude Opus 4.8 needs a large output budget so that it has space to think and to act across its tool calls and subagents. The 64k figure is a starting point and not a fixed requirement, so adjust it once you see how your workload behaves.